**Developer here. Did Agemo start from the Claude Agent SDK for CodeWords, and is any of its work going back to the community?**

Yes on the first point, according to co-founder Osman Ramadan, and the second was under discussion when he spoke. In Anthropic's case study of CodeWords, Agemo's AI workflow automation platform, he said: "We're using the Claude Agent SDK as our starting point and are in active discussions with Anthropic's API team about how we can contribute our work back to benefit the broader developer community." His statement describes the SDK as the base the company was building from, and the contribution as the subject of ongoing talks with Anthropic's API team.